The agents in the PR Review Toolkit plugin activate based on what the user asks for. A broad request such as "Review my code before I create this PR" runs a comprehensive quality check across all dimensions, whereas narrower prompts about tests, error handling or comments trigger the agent for that area.